A consultant has three client requests on his desk. One client wants slide decks that always look alike, another wants a long multi-step process followed the same way each time, and a third has connected a tool to Claude but wants guidance on using it. He wonders whether these are recognized kinds of work.

In "The Complete Guide to Building Skills for Claude", Anthropic says it has observed three common categories of skill use case, and his requests line up with them. Document & asset creation covers consistent, high-quality output. Workflow automation covers multi-step processes that benefit from consistent methodology. MCP enhancement adds workflow guidance to the tool access an MCP server provides. The guide gives each category a real example, in order: frontend-design, skill-creator and Sentry's sentry-code-review.